**We're reviewing a research document that came out of the initiating-coverage skill. Putting word counts aside, what should a reader actually come away knowing?**

The initiating-coverage skill in Anthropic's financial-services repository names five things in its success criteria for Task 1, the Company Research step. A reader of the finished document should understand what the company does and how it makes money. That reader should also be able to grasp the quality and track record of the management team. The remaining three are the company's competitive position, the size of the market opportunity, and the key risks to consider. A reviewer can read the draft against those five points and check whether each one is clear.